Zero data retention (ZDR) can have a broad scope on cloud platforms that serve Claude: it can cover a whole account, project, or subscription. This holds on Claude Models on Google Cloud (Google managed), Amazon Bedrock and Microsoft Foundry. A vendor whose customers apply to Anthropic for ZDR should ask its account team how to send the traffic of the customers who were approved.